Even the default `high` effort calls for a roomy output limit on Claude Fable 5.1 and Claude Fable 5. The same holds at higher levels on Claude Fable 5.1 and at `xhigh` on Claude Fable 5. Tokens that the model spends thinking are counted together with the text of the answer, and the sum cannot exceed the limit. In a Claude API request, that hard limit is `max_tokens`.